**Telling who printed a sign-in prompt: Claude Code or its launching program**

Placement and prefix reveal the origin of a sign-in prompt around Claude Code. A card or banner in the Code tab comes from the launching program, which puts it among the wrapper and IDE errors. The card reads `Sign in again to continue`, and the banner reads `Sign in again to use Claude Code`. A prompt that opens with the words "Authentication required" falls under Claude Code's authentication errors instead, and its full text is `Authentication required · Sign in again to continue`.